The best practices for risk detection, the daily session review in self-hosted Claude Managed Agents, number three:

- **Set up email.** You get notified when a daily check finds high-risk sessions or pauses an agent.
- **Turn it on for all agents.** Agents created later are reviewed automatically.
- **Read findings before you turn on automatic pause.** A pause stops an agent's running sessions, so first see what gets flagged for your agents.